**I keyed our inventory table on plugin name, since names are unique in an org. Why am I getting collisions?**

The assumption is wrong: the Claude Enterprise Plugins API guarantees that a plugin's `name` is unique only inside its marketplace. An organization's inventory spans its own marketplaces and members' personal marketplaces, so two plugins in different marketplaces can share a name.

Stability also depends on the owner. An organization-owned plugin keeps a fixed `name`, whereas a member who renames their own plugin in claude.ai changes the value. A table keyed on names can therefore both collide and lose track of a renamed plugin. Key it on the `plugin_`-prefixed `id`, and keep `name` and `marketplace_id` as ordinary columns.